A backend developer at a language school is building a tutoring chat on Claude through Vertex AI. Three parts of every request repeat: the tool definitions, the teaching instructions and the conversation so far. He assumes that only one of them can be stored for reuse, and he has been trying to pick the largest.

He doesn't have to choose. Prompt caching allows multiple cache breakpoints in a single request, a breakpoint being a spot marked with `cache_control`. The caching order is fixed:

1. Tool schemas
2. System prompt
3. Message history

He can therefore mark the last tool in his list and the system prompt's text block in the same request. If he later rewrites the system prompt but keeps the tools, the tools are still read from the cache, provided that they alone reach the minimum cacheable length.